**An audit scope should cover the whole company by default, no?** *We have three linked Claude Enterprise organizations under one parent, and I planned to request a single new key with `read:org_audit` for all of them.*

That plan won't work with a new key. When the primary owner creates an Enterprise Admin API key with `read:org_audit`, its reach is the one organization where it is created, and the other linked organizations stay outside it. The scope is wide in terms of APIs, spanning read endpoints in user management, the Compliance API, the Plugins API and more, but on a new key it is narrow in terms of organizations. Tell the primary owner, the only person who can create such a key, which organization it should be created in.